A startup founder has read a framework's list of requirements and now has practical questions: how far is the company from meeting them, what should be fixed first, and how long will it take?

The compliance-tracking skill in Anthropic's Operations plugin handles these under gap analysis, one of its four compliance tracking components. The skill describes gap analysis in three parts. It sets requirements against the current state, which shows the distance. It yields a prioritized remediation plan, which orders the fixes. It also yields a timeline to compliance, which answers the question of duration. Gap analyses are among the outputs that the skill tells Claude to produce. The plugin works standalone with the user's input, so the founder can supply the description of the current state herself.